Students on a chemistry practice site want to see how a balanced equation was reached. To offer a "show reasoning" panel, the developer makes a second request asking Claude to explain its first answer.

One request can supply both. In the Claude Messages API, the `thinking` parameter has a `display` field that sets what each `thinking` content block returns. With `"summarized"`, the block's `thinking` field holds a summary of the thinking, which can fill the panel. `display` works with `type: "adaptive"` (Claude decides how much to think) and with `type: "enabled"` (legacy manual extended thinking).

`"summarized"` is the default on Claude 4.6 and earlier models, such as Claude Sonnet 4.6. Claude 4.7 and later models default to `"omitted"`, which leaves the field empty, so a request to Claude Sonnet 5.6 (`claude-sonnet-5-6`) sets it explicitly:

```json
{"thinking": {"type": "adaptive", "display": "summarized"}}
```